The initiating-coverage skill, part of the equity-research plugin in Anthropic's financial-services GitHub repository, creates equity research initiation reports through five tasks and runs one task per request. A user names the task and the company, as in these example prompts:

```
"Use initiating-coverage skill, Task 1 for Tesla"
"Do Task 2 of initiating-coverage for Tesla"
```

A full report therefore takes five separate requests. After each task delivers its outputs, the user reviews them and then asks for the next task.